Application code built on the Claude API's Python or TypeScript SDK does not have to set a beta header by hand just because it authenticates with a token. When either SDK uses an OAuth token or a federation token, it adds the header on its own. What it sends has the name `anthropic-beta` and the value `oauth-2025-04-20`:

```
anthropic-beta: oauth-2025-04-20
```